**Observed thinking length as the benchmark yardstick**

Observed thinking length, meaning how much thinking each model actually produces on a task, is the measure for aligning Claude Sonnet 5 with Claude Sonnet 4.6 in a benchmark. Effort names such as `medium` or `high` should not be used for the pairing. The same effort label corresponds to different intelligence on the two models: roughly, Sonnet 5 at `medium` is comparable to Sonnet 4.6 at `high`.